A technical writer is preparing an internal briefing on serving workflow instructions to agents. Her reviewers asked three things: who has built it, which design choices were made, and what earlier designs looked like. She has a dozen browser tabs open and no clear answers.

One GitHub repository covers all three. modelcontextprotocol/ext-skills holds the specification of the Model Context Protocol (MCP) Skills extension together with the documents of the Skills Over MCP Working Group, which maintains that extension for agent skills (structured instructions for agent workflows). For implementations, she reads `docs/implementations.md`. For decisions, she reads the decision log at `docs/decisions.md`, where changes to the extension are tracked. For earlier designs, she browses the archived design work in `docs/archive`. The repository is at https://github.com/modelcontextprotocol/ext-skills.